**Who learns that a plugin suggestion was triggered**

When Claude Code suggests a marketplace plugin because of something in a session, neither Anthropic nor the marketplace operator receives a report of which pattern matched or what value it matched. The comparison between session activity and a plugin's patterns is done on the user's computer, with no extra network requests. An operator therefore can't rely on Claude Code to tell them which of their patterns fired. This local process is the matching of plugin relevance signals, defined in the `relevance` object of a `marketplace.json` entry.